Priya supports the sales team's software at a logistics company. She has connected Claude to Zoom and wants proof that the connection actually exposes something usable for finding meetings and recordings.

What she needs is the tool discovery check in the zoom-mcp runbook, which ships with the partner-built Zoom plugin in Anthropic's knowledge-work-plugins repository. Tools are the named operations that the Zoom MCP server offers to a client. According to the runbook, discovery is working when the client can see these four:

- `recordings_list`
- `search_meetings`
- `get_meeting_assets`
- `get_recording_resource`

There is one conditional step. If her client exposes raw protocol inspection, Priya should also verify that `tools/list` succeeds. The runbook then has her compare the visible tools with the skill's `references/tools.md` file.